After letting the SDK execute its invoice-lookup function automatically, a bookkeeping app's developer deletes the old event loop. Now the chat window stays empty and paused calls never get an answer.

The session tool runner for Claude Managed Agents, `client.beta.sessions.events.tool_runner` in the Anthropic Python SDK, runs allowed custom tool calls and sends their results. It does not send tool confirmations, and it does not show the agent's messages. It is meant to run beside an event loop that the developer writes with the async client, `AsyncAnthropic`.

That loop sends the `user.message` event, displays `agent.message` text, and answers paused calls with `user.tool_confirmation`. It must also reconnect until the turn is over. The runner is stopped when the loop returns, so a loop that exits on an early end of stream would also halt tool execution while the agent is still working.